The Design capability, found under Artifacts, is what Enterprise admins use with custom roles to phase access to Claude Design, the feature for creating on-brand designs, prototypes, and interactive microsites through conversation with Claude. This approach applies to Enterprise plans and supports a staged rollout, in which a few designers begin and wider groups follow later.